**Q: I'm adding screen sharing with the Zoom Video SDK for Web and can't work out whether `startShareScreen()` wants a video element or a canvas. Which do I give it?**

It can be either, so ask the SDK first. The video-sdk/web skill of the Zoom plugin, in Anthropic's knowledge-work-plugins repository, calls `stream.isStartShareScreenWithVideoElement()` on the media stream before sharing starts. A true result means you pass a video element, cast as `video as unknown as HTMLCanvasElement`. Otherwise you pass a canvas element.

```javascript
const stream = client.getMediaStream();

if (stream.isStartShareScreenWithVideoElement()) {
  const video = document.getElementById('share-video');
  await stream.startShareScreen(video as unknown as HTMLCanvasElement);
} else {
  const canvas = document.getElementById('share-canvas');
  await stream.startShareScreen(canvas);
}
```